**I turned off inline agents for subagents in my `anthropic_beta_agent` config a while ago. If I just delete that line, it goes back to the default, right?**

No. In the `anthropic_beta_agent` resource of the Anthropic Terraform provider, removing `multiagent.multiagent_20261001.subagents.enabled.inline_agents` from the configuration keeps the current value. The attribute controls whether the agent can define inline agents when it spawns session threads, and its default is enabled, but deleting the line does not restore that default. An agent that had it disabled stays disabled. To allow inline agents again, set the value explicitly:

```terraform
multiagent = {
  multiagent_20261001 = {
    subagents = { enabled = { inline_agents = { enabled = {} } } }
  }
}
```